The skill-development skill in the plugin-dev plugin names three things to focus on when writing a skill for a Claude Code plugin. The first is strong trigger descriptions, which use specific phrases that users would say. The second is progressive disclosure, which keeps core content in SKILL.md and moves detail to `references/` so it loads only when needed. The third is an imperative writing style. It presents these as the route to effective skills that "load when needed and provide targeted guidance."